"Portuguese" looks like a perfectly good label, but a language school's script is rejected when it marks a new Claude project with it. "Spanish" and "German" go through without trouble.

The school uses project tags through Claude Platform's Admin API (beta, header `ce-project-tags-2026-10-09`). A tag has a key and a value, and some tag keys take only the values on their list. When the value sent isn't active on that list, the API returns a `400` error whose `error.details.error_code` is `tag_value_not_on_list`.

The fix depends on the value's history. If "Portuguese" has never been on the list, add it and then set the tag again. If it was there once and is now archived, adding it isn't the route: an owner has to restore it.